`pulse_compute.py`, the compute engine behind the morning-plant-pulse skill of Anthropic's Claude for Manufacturing plugin, keeps a `down` line of machines that are down but not on its lockout list. An open stop in the newest export puts a machine on that line until the machine reports good output 7 or more days later. An open repair order in the newest export keeps it there until good output appears two or more days later, or for 30 days if the machine has no output rows.